The generic intake defaults of the legal-clinic plugin (anthropics/claude-for-legal) are starting lists of topics for law students to cover with a new client. Both the `client-intake` skill and the `build-guide` skill use them. For Immigration, the defaults cover status, entry, prior applications, country conditions, family, criminal history and timeline urgency. For Housing, they cover housing type, what happened, lease, habitability and timeline. A supervising attorney running `build-guide` sees these lists and tells Claude what to add, remove or change.